**Q: Am I right that Claude won't blast escalations to the top of our team's alerts channel?**

A: Yes. In the claude-tag-oncall plugin for @Claude Tag, a monitoring channel is a team's standing Slack channel where its alerts land. There, anything that needs a person, such as an escalation or a decision, goes in the alert's thread with the current oncall @-mentioned in that thread, never top-level and never broadcast. The closing `🏁 [Investigation complete]` post also stays in the alert's thread in a monitoring channel. A dedicated incident channel is handled differently: the `🏁 [Investigation complete]` close is also sent to the channel's top level.